**The minimum query for a legacy cost report**

A request for the legacy Claude API cost report has to say where the report begins, and every other query parameter can be left out. The beginning is an RFC 3339 timestamp such as `2024-10-30T23:58:27.427722Z`. In curl, `-G` together with `-d` sends it as a query parameter:

```bash
curl -G https://api.anthropic.com/v1/organizations/cost_report \
    -H 'anthropic-version: 2026-10-21' \
    -H "Authorization: Bearer $ANTHROPIC_API_KEY" \
    -d 'starting_at=2024-10-30T23:58:27.427722Z'
```

The parameter is named `starting_at`. The others on `GET /v1/organizations/cost_report` (`bucket_width`, `ending_at`, `group_by[]`, `limit`, `page`) are optional. New integrations belong on `GET /v1/organizations/analytics/cost` instead.